Fourteen eval cases are all that a small studio has for its Claude-powered chord-progression explainer. Setting half aside would leave too little on either side.

For a small set, eval hill-climbing skips the split. The same applies to a cross-case metric, such as pairwise ordering or ranking, that fragments inside a slice. Each round scores the whole set. Reps, meaning repeated runs of every prompt, tighten the noise. The analyzer, the step that reads transcripts and proposes changes, looks at a few targeted failure transcripts instead of a fixed slice.

The trade-off affects reporting. Per-round scores are labelled directional in the report. An improvement that holds across reps is real signal, so the studio can use it to choose the next change. With no held-out cases, however, the headline is a number for iterating and should not be published.